**When I change a data model that's used all over my codebase, what is Claude Code supposed to handle?**

Anthropic's article on the benefits of agentic coding singles out this case as one where Claude Code particularly shines: keeping a large change consistent. For a data model refactor that touches dozens of files, the article names four things Claude Code ensures. Every reference updates correctly, all type definitions align, database migrations handle edge cases, and tests cover the new structure. Anthropic's argument is that working through the change this systematically catches subtle issues, the kind that might slip past an initial review and only surface later as problems in production.